Windows Subsystem for Linux (WSL) is where Windows users can install the `ant` CLI, the command-line tool for the Claude API. Inside WSL, run the curl install command:

```bash
curl -fsSL https://platform.claude.com/install/ant.sh | sh
```

One condition follows from this setup. If you sign in with `ant auth login` inside WSL, run your code inside WSL as well, so that it finds the sign-in.